You know a string exists somewhere in your project, yet Claude Code's `grep` through the Bash tool reports nothing. The file may never have been searched. On macOS, Linux, and WSL, the shell's `grep` is by default the embedded `ugrep`, and its recursive searches pass over binary files and files listed in `.gitignore`. To include those files, tell Claude to run `command grep -ra`, which calls the system's own `grep` instead.